**Only one skill, so I dropped it at `.claude/skills/SKILL.md`. Managed Agents ignores it. Bug?**

That is expected, because a skill needs its own directory. In a repository mounted with the `github_repository` resource (cloud sandboxes only), Claude Managed Agents discovers skills at `.claude/skills/<skill-name>/`, exactly one directory level deep at the repository root. Move the file to something like `.claude/skills/deploy/SKILL.md` and start a new session.

These locations are not discoverable:

- A bare `.claude/skills/SKILL.md` has no skill directory.
- A path such as `.claude/skills/tools/code-review/SKILL.md` is nested too deep.
- A `skills/` directory outside `.claude` is not scanned.
- A `.claude/skills` inside a package subdirectory is missed by the scan, though those skills can still surface when the agent reads files under that subtree.